**How to link your organization to a platform with linked billing**

Linked billing, a beta feature of the Claude Platform, lets an Anthropic customer pay for Claude API usage on a third-party platform by linking its Claude Platform organization. These steps are for the customer.

1. **Find a platform.** Claude Marketplace shows the platforms that offer linked billing. You can link your organization from any supported platform.
2. **Note which settings don't apply.** Requests run in the platform's organization even when the usage is billed to yours. Settings in your own organization, such as IP allowlists, encryption keys and data retention, do not apply to those requests.
3. **Have the right person approve.** Linking goes through a flow that Anthropic hosts. A Console user with an Owner, Admin or Billing role approves the link, which is made once for the whole organization. The process is the same for an individual developer and for a large team, and each platform you link needs your approval.
4. **Pay through Anthropic.** Once linked, you can draw down from your existing Anthropic commitment or pay as you go.
5. **Set a limit.** You can give each platform its own monthly spend limit, or set a default that applies to each one.
6. **Watch the spend.** Console shows spend for each linked platform.
7. **Unlink when you choose.** You can unlink at any time, directly from Console.